Starting over with a Claude Code plugin marketplace that you have been testing on your machine takes a single shell command. The marketplace is removed and its plugins are uninstalled in the same step, so expect those plugins to be gone afterward and don't plan on uninstalling each one separately. If the marketplace is called `my-marketplace`, the command is `claude plugin marketplace remove my-marketplace`.